No transcript exists for a cloud session before it starts, so asking the Claude Compliance API for its messages too early yields a 404. The usual reading of a 404, that the content was deleted or never existed, does not apply in this case. The messages endpoint answers this way for as long as the remote session is being provisioned, which is the state called `pending`.